`ToolUseID` and `CustomToolUseID` belong to different reply types in the C# SDK for Claude Managed Agents (beta). `ToolUseID` sits on `BetaManagedAgentsUserToolConfirmationEventParams`, next to a `Result` of `"allow"` or `"deny"`. `CustomToolUseID` sits on `BetaManagedAgentsUserCustomToolResultEventParams`, next to `Content` and `IsError`. Each one takes the `ID` of the tool call event that is being answered.

```csharp
var verdict = new BetaManagedAgentsUserToolConfirmationEventParams
{
    ToolUseID = call.ID,
    Result = "deny",
};
var output = new BetaManagedAgentsUserCustomToolResultEventParams
{
    CustomToolUseID = call.ID,
    Content = [new BetaManagedAgentsTextBlock { Text = "3 rows updated" }],
    IsError = false,
};
```